**Recommendations in Claude Code's `/usage` breakdown**

Recommendations is the part of the `/usage` plan breakdown in Claude Code (Pro, Max, Ultra, Team, and Enterprise plans) that suggests changes, one per row. Every row opens with a share of recent usage, never below 10%:

```text
25%  Trim ~/code/api/CLAUDE.md · 49k tokens per request
```

The 25% here is the portion of usage that the row applies to. It is not a prediction of how much trimming the file would save. A single request can count toward more than one row, so the shares may total more than 100%.